Lowering a support ticket's priority later is easier than recovering from a missed SLA, meaning a response deadline that has already passed. For that reason, a ticket that could belong to either of two priority levels, for instance P1 or P2, is given the higher one. The guidance applies to cases of doubt. It comes from the triage best practices in `/ticket-triage`, the skill in Anthropic's customer-support plugin that assigns tickets a P1–P4 priority.